**`MCP_SANDBOX_PORT`, `SERVER_PORT` and `MCP_APP_ORIGIN_PORT`**

`MCP_SANDBOX_PORT` sets the port of the MCP Apps sandbox in the MCP Inspector web backend. Its default is `6275`, and `0` asks the OS for a free port. `SERVER_PORT` was the proxy port in v1 and is now only a fallback for the sandbox port when `MCP_SANDBOX_PORT` is unset or invalid. `MCP_APP_ORIGIN_PORT` sets the port of the app-origin server, used by MCP Apps that declare `_meta.ui.domain`. It defaults to `6278`, and `0` again asks the OS.

```bash
MCP_SANDBOX_PORT=0 MCP_APP_ORIGIN_PORT=0 mcp-inspector --web
```